`campaign-analyst`, a component of the Hermoso Ads Reporting plugin for Claude, reads a paid-ads account like an analyst, working with Hermoso. It takes the last 14 days of campaign results from the user's connected ad accounts and turns them into four kinds of guidance: what to scale, what to pause, what to fix and what to test.